**We automate member offboarding for our Claude Enterprise org with the Admin API. How do I extend that to departing admins?**

That part can't be automated through the API. In a Claude Enterprise organization, the Admin API does not remove organization admins. They are removed in claude.ai organization settings at https://claude.ai/admin-settings.

The members endpoints do apply to Enterprise organizations, called with an Enterprise Admin API key created in claude.ai, so your existing automation has a place. For a departing admin, have the workflow hand off to a person who completes the removal on that settings page. You may have seen admins removed by API elsewhere: Claude Console organizations allow it with the right credential, although in a few of them the request returns a 400 error with any credential.